**Q: Canvas + Claude for Education. What's the order of operations?**

Three stages, done in this sequence:

1. In Canvas LMS, create a Claude LTI Developer Key under Admin -> Developer Keys. Saving it generates a Client ID.
2. Still in Canvas, install the Claude LTI as an app under Admin -> Settings -> Apps, using that Client ID.
3. In Claude for Education, turn on the Canvas integration under Organization settings > Connectors.

The order matters because later stages use values from earlier ones. Installing the app requires the Client ID from the developer key, and enabling the Canvas connector in Claude for Education asks for that Client ID plus a Deployment ID that you find in the installed app's settings in Canvas.